A build engineer at a logistics firm updates the company's Rust compiler on a slow, fixed schedule and worries that a new release of the Claude client will suddenly demand a newer one. Anthropic's Rust SDK, the `anthropic` crate, has a stated policy for its minimum Rust version, the oldest compiler that it supports. The minimum rises only in a minor release, and only to a compiler that is at least six months old. The changelog announces the rise three months ahead, so that is the place for her to watch.

Two exceptions limit the promise. A security fix may shorten both periods, the six months and the three months. Pre-releases are exempt from the policy, and the SDK is in public beta as pre-release software, so she should check each upgrade against her compiler.